An office manager runs an internal tool that schedules Zoom meetings for the whole sales team. It works for his own meetings, but Zoom blocks it when he tries someone else's.

The tool receives HTTP 403 and this body:

```json
{
  "code": 3001,
  "message": "This user is not allowed to access this resource."
}
```

In the Zoom plugin, a partner-built plugin in Anthropic's knowledge-work-plugins repository, the common-errors reference labels this a missing permission and advises three checks. Verify that the user has an appropriate role, Admin or Owner. Check whether the endpoint requires admin-level scopes, where a scope is a permission added to the app. Use an account-level scope, for example `meeting:write:admin` instead of `meeting:write`.

The manager therefore confirms his own role on the account and asks the tool's developer which of those two scopes the app uses. Code `3001` also appears with a different message, so the wording should be compared.